**Q: Why does `updatedAt` on a Claude Tag credential advance every time my Java job runs? I believed no-op requests never wrote anything.**

Check whether the job includes the credential's secret in its request. The Claude Tag API's general rule is as you remember it: a request that alters nothing writes nothing. Sending a credential's secret is the one exception. That request always moves the credential's timestamp, even when it changes nothing else.

The field is `updated_at`, exposed as `updatedAt` in the Java and PHP SDKs and `UpdatedAt` in C# and Go. If you want the timestamp to stay still on routine runs, send the secret only when you intend to set it. The Claude Tag API is a beta for Claude Enterprise organizations only.